**Q: Doesn't linking our internal org in the Verification Portal count as proof that Enterprise Frontier Safeguards is working for our analysts? I was about to close the ticket.**

Linking is only the first step, so leave the ticket open. For a company that serves Claude to customers, the internal organization is the separate one for staff use of Claude. Once it's linked or created, you wait for any copy of Legacy zero data retention (Legacy ZDR) that the portal says it makes. Next, you set up Enterprise Frontier Safeguards (EFS, in beta) in a new workspace there.

Verification comes last: open the EFS setup guide and follow its "Check your setup" procedure. An organization created in the portal also needs its own credits or a contract before it can send requests.